A phase might one day start without appearing among those a workflow declared, and a Claude Managed Agents (beta) client should still have something to display. The safe label in that case is the identifier itself. For a dynamic workflow run, the identifier is `workflow_run_phase_id` on the `workflow_run.phase_started` event. At present it always matches an `id` in the `phases` list from `workflow_run.created`, which supplies the `name`. This Python helper, over `phases` as dicts, covers both outcomes:

```python
def phase_label(phases, phase_id):
    for phase in phases:
        if phase["id"] == phase_id:
            return phase["name"]
    return phase_id
```